# Four misconceptions about `type` in the Claude API PHP and Ruby SDKs

API version `2026-10-21` arrives with SDK releases (Ruby v2 and the corresponding PHP release) in which a required field with only one possible value is a constant instead of a single-member enum. Most are the `type` of beta Managed Agents classes. Several wrong conclusions are easy to draw from that.

**"Now `type` can be deleted everywhere."** Only SDK objects and certain method arguments gained a default. `Anthropic::Beta::Sessions::BetaManagedAgentsTextBlock.new(text: "Hello Claude!")` works in Ruby, and so does omitting `type:` from `client.beta.sessions.resources.add`. PHP's `$client->beta->sessions->resources->add()` falls back to `'file'`. A PHP array still needs `'type'`, and a Ruby hash still needs `type`, as in `{type: "user.message", content: [{type: "text", text: "Hello Claude!"}]}` passed within `events:` to `client.beta.sessions.events.send_`.

**"PHP still accepts the enum case."** For these properties, `withType()` and the `type` argument of `add()` take the string alone. Cases such as `Anthropic\Beta\Sessions\Events\ManagedAgentsTextBlock\Type::TEXT` are gone, and comparisons change accordingly:

```php
// Before
$event->type === Type::AGENT_MESSAGE->value;

// After
$event->type === 'agent.message';
```

**"Every `type` enum was removed."** Optional properties keep theirs. The `type` of `Anthropic\Beta\Environments\BetaPackages` in PHP is one example.

**"Ruby strings type-check for model instances."** Under Sorbet they no longer do. The field is a `Symbol`, and `Type::OrSymbol`, which had also allowed a `String`, disappeared together with `Type::TaggedSymbol`. Replace `.new(type: "text")` with `:text`, or drop the keyword. RBS users lose each class's `type_` alias, and the field is typed as the literal, such as `:text`.